# Design note: visibility and hardening for a self-hosted Claude Agent SDK service

**Context.** Our service runs Claude Agent SDK agents in containers that we operate. Every concurrent session is a separate `claude` CLI subprocess with its own process tree and transcript file, so N sessions means N subprocesses to watch and to contain.

**Reference material.** We use Anthropic's Hosting cookbook as the walkthrough for hosting an agent. It is the notebook `07_Hosting_the_agent.ipynb`, found in the `claude_agent_sdk` folder of the GitHub repository `anthropics/claude-cookbooks`.

**Observability.** A hosted Agent SDK deployment can export three kinds of OTEL (OpenTelemetry) data: traces, metrics and logs. They go to the operator's own collector, and we will export all three to ours.

**Security.** Secure deployment of the Agent SDK spans three areas, and we assign work under each.

- *Network controls.* Our proxy applies egress rules per tenant, such as distinct outbound IPs, credentials or domain allowlists, so that a compromised tenant cannot exfiltrate data through another tenant's outbound policy.
- *Credential management.* Tenants supply their own API keys. We refuse a blank key before calling `query()` and set `ANTHROPIC_API_KEY` to the tenant's key in the `env` option. Our own credentials stay out of the container, and so do provider variables such as `CLAUDE_CODE_USE_BEDROCK`, which override even a valid tenant key.
- *Isolation hardening.* The SDK reads settings and `CLAUDE.md` memory files from the filesystem by default, which can leak context between tenants in a shared container. Each tenant therefore gets its own `cwd` and `CLAUDE_CONFIG_DIR`. We also pass `settingSources: []` in TypeScript and set `CLAUDE_CODE_DISABLE_AUTO_MEMORY=1`, because auto memory loads regardless of `settingSources`.